Following instructions well is not something a pretrained language model is inherently good at. To bring such a model closer to what people prefer, whether that means better instruction following or a more chatbot-like manner, it can go through a reinforcement learning process guided by feedback from humans. Claude, Anthropic's AI assistant, went through this kind of training so that it would be more helpful. The method is called reinforcement learning from human feedback, abbreviated RLHF.